The completion badge for the Claude Academy course AI Fluency for educators is added to a learner's account once the learner passes the final quiz, which takes a score of 80% or higher. From the account, the learner can view the badge and share a verifiable link to it.